A cloud architect at a retailer wants her developers' Claude Code inference to run through the company's AWS account, and she would prefer not to paste any keys into a configuration file.

The Claude apps gateway does this with an Amazon Bedrock upstream. An upstream is an entry in `gateway.yaml` that says where inference goes, and this one takes a region and AWS credentials:

```yaml
upstreams:
  - provider: bedrock
    region: us-east-1
    auth: {}
```

The empty `auth` block is the preferred form. It makes the gateway use the AWS SDK's default credential chain: environment variables, `~/.aws/credentials`, an ECS task role, EC2 instance metadata, or IRSA on EKS. For production, she should give the gateway pod an IAM role instead of embedding static keys in a container image.